**Status code for calling an out-of-scope endpoint with a Workload Identity Federation token?** *Writing error handling.*

HTTP 403. Every federation rule carries an `oauth_scope` that fixes which Claude API endpoints the minted access token can reach, and a request to any endpoint outside that scope is answered with a 403.

Suppose the rule grants `workspace:inference`, which covers Messages, Models and the OpenAI-compatible chat endpoint. Calls to Messages are within scope, but a request to the Files endpoints with the same token returns 403, because Files access comes with `workspace:developer`. When your handler sees this status, compare the endpoint with the granted scope. The token response from `POST /v1/oauth/token` reports it in the `scope` field.